Sending mail, changing events and posting in Teams could happen without an approval question in Chat and Cowork on people's computers after Claude Desktop v18.57950.1 (2026-12-08). In third-party (3P) deployments, this followed when an `allow` named the tool and came from device management or the Admin Console, including entries saved before the update. Administrators who want people to keep approving these actions choose `ask` instead, in the `toolPolicy` of the built-in Microsoft 365 connector.